**My hook compares a number from the plugin's settings file, and it goes wrong when someone leaves that line out. How should I guard against that?**

Give the variable a default value. The plugin-settings reference in the plugin-dev toolkit for Claude Code lists having no default values as an anti-pattern. When a field is missing from the `.claude/plugin-name.local.md` frontmatter, the variable extracted from it may be empty, and the reference warns that a numeric test such as `[[ $MAX -gt 100 ]]` fails in that case.

```bash
# BAD: Fails if field missing
if [[ $MAX -gt 100 ]]; then
  # MAX might be empty!
fi

# GOOD: Provide default
MAX=${MAX:-10}
```

The expansion `${MAX:-10}` keeps the existing value when there is one and otherwise supplies 10.